Claude sees a `tool_result` marked `is_error: true`, and the gated action, such as an outgoing email, never happens. A Go program gets this outcome on the Claude API by having the permission check at the start of a tool handler return an error ahead of the work. This is how the beta tool runner, `BetaToolRunner`, expresses a denied call. Keep `MaxIterations` configured alongside it, because that setting bounds the loop.